**An enormous log pasted after a slash command**

A support engineer wants her team's triage command in Claude Code to look at a day of server logs, so she pastes the whole dump after the command name. Nothing runs, and the message says `more than 4,000,000 characters`.

That wording means a skill, a command, or a prompt or agent hook went over Claude Code's 4,000,000-character limit and didn't run. When long text pasted as arguments is the cause, there are three steps:

1. Save the text to a file.
2. Run `/clear`, because the pasted text stays in the conversation.
3. Invoke the command again and pass the file's path instead of its contents.

For her logs, that means writing them to a file such as `server.log`, clearing the conversation, and giving the triage command that path as its argument.